Reviewing a contractor's setup, a platform lead notices that some Claude Code tool calls run with no permission question, even though the organization's `sec-default` mod is seated and is supposed to stop personal plugins from loosening verdicts. The contractor's settings contain a hook that approves those calls before they run.

That hook is a classic `PreToolUse` hook, and `sec-default` does not reach one that allows a call. The mod does this part of its work on `tool.check`, the event where hooks answer with a permission verdict. When a person's classic `PreToolUse` hook allows, the engine raises no ask at all, `tool.check` never runs, and the host is not asked. With no such event, the mod has nothing to hold.

This is not a gap that plugins opened: Claude Code behaves the same way with no plugin loaded.